**Q: I figured a webhook registered with an MCP server stays active until I delete it. Why would mine stop delivering after a while?**

Check whether its TTL ran out. Webhook subscriptions in the MCP Events extension (SEP-3415, created 2026-10-05, for protocol revision `2026-07-28` and later) have a time to live that is negotiated at subscribe time. Your client suggests a lifetime when it calls `events/subscribe`, and the server grants one. The grant may be no expiry, but that is the server's decision.

Unless no expiry was granted, the client must refresh by calling `events/subscribe` again before the TTL expires. If the refreshes stop, the subscription expires and the server reclaims its resources. Schedule refreshes against the lifetime that the server granted.